`types/claude-code.d.ts`, in the `mods/` folder of the anthropics/claude-code repository, is a generated file. Its text is the same, byte for byte, as the declarations embedded in the Claude Code engine. The file holds no tool table, which leaves a tool's input untyped there. A hook that reads a field of that input, for example a Read's `file_path`, narrows it.